**Q: What's in the Wrangler config for the Workers MCP template? I need the exact values.**

The `build-mcp-server` skill in Anthropic's mcp-server-dev plugin shows the `wrangler.jsonc` that ships with the Cloudflare Workers MCP template:

```jsonc
{
  "name": "my-mcp-server",
  "main": "src/index.ts",
  "compatibility_date": "2025-03-10",
  "compatibility_flags": ["nodejs_compat"],
  "migrations": [{ "new_sqlite_classes": ["MyMCP"], "tag": "v1" }],
  "durable_objects": {
    "bindings": [{ "class_name": "MyMCP", "name": "MCP_OBJECT" }]
  }
}
```

The `main` field points to `src/index.ts`, the compatibility date is `2025-03-10`, and the one compatibility flag is `nodejs_compat`. A single migration tagged `v1` lists `MyMCP` under `new_sqlite_classes`. The Durable Object binding is named `MCP_OBJECT` and refers to the class `MyMCP`, the server class that extends Cloudflare's `McpAgent` wrapper, which uses Durable Objects for session state.